Lena, a grant writer, is about to type "cut the budget section and update the file" into Claude Cowork, where Claude edits files for her. Both verbs are ambiguous. "Cut the section" might mean removing it from view or deleting it from the file, and "update the file" might mean rewriting it or adding to it. Whenever the wrong reading would be irrecoverable, a Cowork prompt should spell out which meaning is intended. Wordings like these leave no doubt:

```
Remove the section from the draft, but keep the file.
```

```
Add a new appendix; don't rewrite the existing sections.
```

Each states the action and also what must survive it. Before submitting, Lena scans her prompt for destructive verbs and replaces any loose ones with this kind of explicit instruction.